Halfway through a prototype for a museum's exhibit guide, Lucas counts a dozen places where his Python notebook builds a message dictionary by hand and repeats the same call to the Anthropic API. One copy has a typo in the role name. He wants something tidier before adding more turns.

The Claude Academy course "Building with the Claude API" suggests three small Python helper functions for easier conversation management. `add_user_message(messages, text)` appends what the visitor said to the history list. `add_assistant_message(messages, text)` appends Claude's reply. `chat(messages)` sends the whole list to Claude and returns the text of the answer. Lucas writes these functions himself in his own code. They wrap up the bookkeeping that every multi-turn conversation needs, given that the Anthropic API keeps no messages between requests.